**Files generated in Claude Academy's liver example**

Claude Academy's genomic data analysis example compares gene expression in adult and pediatric liver parenchymal cells. In that example Claude generated five files:

- a heatmap of the top 50 genes from each group
- a pathway analysis comparing pathway enrichment
- a detailed summary of gene statistics
- a full pathway analysis with complete pathway details
- a pathway summary table of summary statistics

Claude produced them from two uploaded datasets, one of pediatric-enriched genes and one of adult-enriched genes.